**Decision guide: which Notion Memory skill fits the job?**

Notion Memory, a plugin in the Claude marketplace, pairs its own notion-memory skill with four others. Its listing calls these the 4 official Anthropic Notion skills and names them knowledge-capture, meeting-intelligence, research-documentation and spec-to-implementation. The questions below cover three of the four, following the listing's descriptions.

**Is a meeting coming up?** The matching skill is notion-meeting-intelligence, which prepares meeting materials. It first gathers context from Notion and then enriches that context with Claude research. Two documents result, an internal pre-read and an external agenda, and the skill saves both of them to Notion.

**Is the information you need spread over many Notion pages?** That situation calls for notion-research-documentation. This skill searches across your Notion workspace and synthesizes what it finds on multiple pages. The outcome is comprehensive research documentation, stored as new Notion pages.

**Do you have a spec that needs to be built?** Choose notion-spec-to-implementation when the starting point is a product spec or a tech spec. Spec pages are broken down into detailed implementation plans that set out clear tasks along with acceptance criteria. What you get is a set of concrete Notion tasks that Claude Code can implement.

The expected deliverable is a quick way to tell the three apart. A pre-read and an agenda come from meeting intelligence, new pages of synthesized findings come from research documentation, and tasks for Claude Code come from spec-to-implementation.